**Predict the outcome: four session requests in Claude Managed Agents**

GitHub access in Claude Managed Agents is in beta (header `managed-agents-2026-04-01`) on the Claude API, Claude Platform on AWS, and Claude Models on Google Cloud (Anthropic managed). Each case below describes a session that mounts a repository with a `github_repository` resource. Decide what happens before reading the answer.

**Case A.** The `url` is an SSH address copied from a developer's git remote.
*Outcome:* The request is rejected with an `invalid_request_error`. Only the HTTPS form `https://github.com/<owner>/<repo>` is valid.

**Case B.** The `url` is `https://github.com/org/repo.git`.
*Outcome:* The same `invalid_request_error` comes back. HTTPS alone is not enough, and the `.git` suffix has to be removed.

**Case C.** The URL is correct, the repository is private, and `authorization_token` is absent.
*Outcome:* Session creation goes through, since the field is optional. The clone fails afterward. Supplying a token that has the `repo` scope fixes it. A successful create call is therefore no proof that a private repository was cloned.

**Case D.** The URL and token are fine. The agent declares the GitHub MCP server at `https://api.githubcopilot.com/mcp/`, the environment is `limited`, and its `allowed_hosts` list omits that server's host.
*Outcome:* Session creation fails with a 400 error. Listing the host resolves it, and so does setting `allow_mcp_servers` to `true` in the environment's networking, which disables the check. The list is spelled `allowedHosts` in Java and PHP and `AllowedHosts` in C# and Go. The switch is `allowMcpServers` in Java, `allowMCPServers` in PHP, `AllowMcpServers` in C# and `AllowMCPServers` in Go.